An administrator holding a repository's downloaded ZIP with a whole set of plugins can upload it to Claude for Government as one file, known as a marketplace archive. An individual plugin package or a lone skill can be uploaded the same way. In every case the upload is a single `.zip` or `.skill` file, and the place that accepts it is the **Plugins** card under **Settings > Config**.